**I run a small YouTube channel and already have a good photo for my next video. A friend told me the ZSky plugin for Claude can turn it into a thumbnail with the title text on it. Is that right?**

Yes, according to ZSky's listing on the Claude marketplace. Making a YouTube thumbnail or cover with a correctly spelled headline is the first job that the listing names. The starting point has to be an image you provide, such as your photo, because ZSky finishes existing images and does not generate new ones. The listing also says that the work runs on your own machine, on the files you supply.